**Q: I assumed my git token is only used by git itself. Does connecting a self-hosted server to Claude Code's `/ship` change that?**

Yes. Once you connect your company's own GitLab or Bitbucket Data Center server, Claude Code's `/ship` and `/steward` commands send your saved password or token to that server's web API. These are the commands that get a pull request ready to merge: `/ship` includes a review, and `/steward` skips it. Because your credentials go to the server, connect only one that you trust.

To stop the commands from sending them, open `~/.claude.json`, find `codeHostReads`, and change `yes` to `no` under it.